**Q: Can I clear the old connect token out of our secrets manager before loading the new one onto the Docker Compose host? It's a Claude Enterprise MCP tunnel.**

A: Leave it there until it's revoked. Storing the new token replaces the one on the host, so first make sure that your secrets manager has the old one. Then run this from the deployment directory:

```bash
(
  sudo -v && printf 'Connect token: ' && read -rs TOKEN; echo
  [ -n "$TOKEN" ] && printf %s "$TOKEN" |
    sudo install -m 0400 -o 65532 -g 65532 /dev/stdin data/connect-token &&
    sudo ls -l data/connect-token
)
```

The token lands in `data/connect-token`. In the listing, look for the current time and a size above zero. Stay in this shell for the remaining steps.